# Decision guide: replacing a weak opening, by content type

In the GitHub repository anthropics/knowledge-work-plugins, the partner-built folder holds Brand Voice, a Tribe AI plugin for Claude Cowork. Its reference file before-after-examples.md illustrates content types that include a cold outreach email, a follow-up email, an enterprise proposal executive summary and a LinkedIn post. Three of those rewrites, each for a fictional company, show what replaces a generic opening.

**If the draft is a cold outreach email** and it starts with "I wanted to reach out", the example cuts the phrase and gets to the point at once, which the file labels with the voice attribute Direct. Where the draft hedges with "I think our product could be", the rewrite leads with a bold claim and specific data, labeled Confident. Where it promises to make teams "more productive", concrete numbers go in, labeled Data-driven.

**If the draft is a follow-up email** that only says it is "following up", the governing principle is "Add new value each touch". The file allows no empty follow-ups, so the enforced version supplies new material, in this case benchmark data.

**If the draft is an executive summary for an enterprise proposal** beginning "We are pleased to submit this proposal", the example opens with the client's own metrics. It then strips filler until every sentence carries information, states specific numeric outcomes, and sets out a clear implementation timeline.